`MCP_TIMEOUT` caps how long Claude Code waits for an MCP server that is still connecting before an `mcp_tool` hook calls its tool. The wait also stays within the hook's own `timeout`. Claude Code waits only on events where a hook can block or change the result, such as `PreToolUse` or `Stop`. On observational events, such as `Notification` or `SessionEnd`, there is no wait for the connecting server.